System-prompt authority is not limited to the top-level `system` field on the Claude API: a `role: "system"` message appended mid-conversation has it as well. On models with preserved thinking, such as Claude Fable 5.2, the message also becomes part of the record against which later `thinking` blocks are checked. A change delivered this way is as strong as re-rendering the prompt, and no earlier thinking is invalidated. The message must follow a user message, or an assistant message ending in a server-tool result; elsewhere it is a 400.

```json
{"role": "system", "content": "..."}
```